The Claude product overview page from Anthropic numbers three ways to give Claude more. Item 01, "Take tasks off your desk," covers mining data, pulling information together and making a first draft. Item 02, "Turn ideas into something real," has a user bring a half-formed idea and get back a polished deck, working prototype, financial model or editable draft. Item 03, "Extend what you can do," lists building on ideas, clarifying problems, uncovering insights, expanding logic and taking on work the user couldn't get to before.